A high school robotics teacher brings home a small pocket computer with a keyboard from a maker program and wants it working before Monday's class, without learning how to load firmware by hand. The device is an M5Stack Cardputer-Adv from claude.com/cwc-makers, and the cwc-makers plugin in the anthropics/claude-plugins-official repository has a slash command for this job. The command is `/maker-setup`, defined in `commands/maker-setup.md`. It onboards a Code-with-Claude Makers Cardputer in three parts: fetching the build-with-claude repo, flashing firmware, and installing the Claude Buddy apps. It assumes that the Cardputer-Adv is already plugged in over USB-C, so the teacher connects the cable first. She then installs the plugin and types the command:

```
/plugin install cwc-makers@claude-plugins-official
/maker-setup
```